**Adapting an agent's communication to its audience**

An agent that serves several stakeholders needs to change how it presents its findings depending on who reads them. The Claude Cookbook's chief of staff example, written in Python with the Claude Agent SDK, solves this with custom output styles stored in the directory `chief_of_staff_agent/.claude/output-styles`. A caller selects one per query by name. For the hiring-impact analysis in the final demo, the selection is made through the `output_style` argument of the example's `send_query()` wrapper, set to `"executive"`.

```python
from chief_of_staff_agent.agent import send_query

result, messages = await send_query("/budget-impact hiring 3 senior engineers.", output_style="executive")
```